On a Thursday afternoon, a contracts manager at a construction firm is handed an 80-page master agreement and asked for early reactions by morning. He would like to see the parts that matter most before anything else, without giving up a thorough pass.

The `/review-contract` skill in Anthropic's Legal Productivity Plugin has an instruction for this case. For very long contracts, which it defines as 50+ pages, Claude is told to offer to focus on the most material sections first and then do a complete review.

Two details matter for him. It is an offer made to the user, so he can take it up or not. And the focused pass is only a first stage, with the full review following it. At 80 pages his agreement is past the threshold, so the instruction applies.